**`kill_subagents` for dismissing helpers**

`kill_subagents` is the lead agent's tool for cancelling helpers it no longer needs in the Claude Cookbook recipe "Async multi-agent orchestration" (June 2026, Anthropic Python SDK). It takes `subagent_ids`, an array containing at least one helper name. After the helpers have reported and are waiting for further instructions, the lead dismisses all three in one call, and the result names the cancelled helpers:

```
kill_subagents({'subagent_ids': ['helper1', 'helper2', 'helper3']}) → cancelled: helper1, helper2, helper3
```